**How do I find out, per email domain, whether SSO is mandatory? Is it one switch for both Claude.ai and the Claude Console?**

There are two separate booleans. The Compliance API's `GET /v1/compliance/organizations/{organization_id}/settings` returns a `verified_domains` setting, and each entry has four fields:

- `domain`: the verified domain name.
- `idp_connection_ids`: the identity provider (IdP) connections the domain routes single sign-on to.
- `sso_claude_ai_enforced`: whether someone with an email address on that domain must use single sign-on for Claude.ai.
- `sso_console_enforced`: whether the same requirement applies to the Claude Console.

The domains belong to the parent organization, and the setting is returned only to API keys that are not restricted to a single organization.